**A slim image and hooks she didn't write**

Grace trimmed her runner image to the minimum, removing Python, and left Claude Code on an older version. She then learns that Anthropic can send hooks to sessions, and wonders whether they would overwrite hers and whether they would run at all.

In Claude Code self-hosted environments (public beta on Team and Enterprise plans), Anthropic's control plane, which sends each session its work, can supply Claude Code hooks. The runner installs them alongside, not over, the operator's configuration, so Grace's hooks stay. The control plane populates the scripts from fixed constants in its own deployment, never from per-session or third-party input.

Her image has two gaps. Supplied hooks require Claude Code v2.1.229 or later, and older runners ignore them. They also run `python3`. Grace updates Claude Code and installs `python3` in the runner image.